# Who decides how much Claude thinks: the developer or the model

The Claude API offers two kinds of thinking, which differ in who sets the amount of reasoning. Under extended thinking, the developer picks a number of tokens and sends it as `thinking: {type: "enabled", budget_tokens: N}`. Under adaptive thinking, the request carries `thinking: {type: "adaptive"}` with no budget at all, and Claude determines when and how much to reason. Anthropic's evaluations found that adaptive thinking reliably performs better.

Model generation decides which of the two a request can use:

| Model | What happens with `budget_tokens` |
| --- | --- |
| Claude 4.7 and later | The API answers with a 400 error. |
| Claude Opus 4.6, Claude Sonnet 4.6 | Accepted, but extended thinking is deprecated on these models. |
| Claude Mythos Preview | Accepted. |
| Claude 4.5 and earlier | Extended thinking is the only kind supported. |

A team on Claude 4.5 or earlier cannot switch modes in place. It keeps its budget until it migrates to a more recent model.

For everyone else, the change touches three fields. The `thinking` field becomes `{type: "adaptive"}` and loses `budget_tokens`; on models where thinking is always on or on by default, the field can simply be left out. Next, `output_config.effort` takes over as the control for thinking depth. Finally, `max_tokens` must be large enough to hold the thinking and the response text together.